An assistant at a small jewelry studio was told to fill in the hidden text fields on each product page. To save time she pasted the product name into every one, and now she wants to know whether that counts as done.

Under the catalog refresh in the `seo-ai-visibility` skill of Anthropic's Small Business plugin, it does not. Image alt text passes only when it is present on every image and describes that image; a copy of the product title fails. A necklace with four photos needs alt text on all four.

The SEO title and description are scored together as a separate field. They pass when they are present, unique, under the length limits and distinct from the product title. Her pasted names would fail that check too, because they repeat the product title. Each failure comes back with a reason.